**Q: Can I get Claude to critique and revise its own design before showing me, rather than me typing "make it better" five times?**

Yes, by building the iteration into a Skill, a reusable set of instructions and reference files for Claude. The Skill can embed refinement as a process of its own, replacing several rounds of prompting. Add quality-standard questions that force Claude to evaluate its work against standards and benchmarks. In Claude Academy's design skill example, these include what the piece is for, what it could learn from, and element-by-element analysis of typography, color and layout. The technique is used to make Claude reject generic choices and opt for more creative, unique design decisions.